A product marketer would like to keep an eye on a competitor's public pricing page over several months. Looking at a web plugin for Claude, he wants to know which tools handle that kind of watching.

In Parallel Search, a plugin in the Claude marketplace, the feature is web monitoring, which the listing describes as a way "to track changes over time." Four of its tools carry the monitor name:

```
web_monitor_create
web_monitor_list
web_monitor_events
web_monitor_cancel
```

He has to sign in to Parallel first, because monitoring is one of the features that require it, unlike Search and Fetch, which work without an account subject to usage limits. Each scheduled monitor run is billed, and tool availability varies by account and client.